A computer science student reviewing an agent's generated script is puzzled by a line that passes curly braces into a function she never saw defined in that script. She is looking at Programmatic Tool Calling (PTC), a Claude API feature in which Claude writes code that calls tools within the code execution environment, without a round-trip through the model for each invocation.

In that code, a tool is called as a Python function that takes its input as a single dictionary. The Claude Cookbook example of November 24, 2025 shows `claude-sonnet-4-6` writing:

```python
get_custom_budget({'user_id': emp_id})
```

Here `get_custom_budget` is the tool that checks whether an employee has a custom travel budget exception, and the dictionary is its whole input. The resulting Tool Use block displayed the same shape, for example `{"user_id": "ENG003"}`. The example requires Python 3.11 or higher and Anthropic Python SDK >= 0.72.